**Design note: replies from an Inference hooks security server**

This note covers an AI security server for Inference hooks, the Claude Enterprise feature that waits for an allow or deny verdict before Claude processes a prompt or tool call. Sustained failures attributable to the server trip a circuit breaker that stops enforcement, so the design avoids the errors that count toward it.

**Reply on time.** A verdict that misses the configured timeout produces `DlpWebhookTimeoutError`.

**Reply with 200.** Any other status, redirects included, produces `DlpWebhookStatusError`. Its **Recent errors** entry can list the status and the size of the body Anthropic sent, as in `HTTP 413` · `1.3 MB`.

**Keep the body valid and small.** A 200 whose body exceeds 64 KiB or isn't a valid verdict produces `DlpWebhookResponseError`.

**Use an allowed host.** A URL whose host is a private or internal IP address, an IPv6 address or `localhost` produces `DlpWebhookDisallowedAddressError`. A hostname that merely resolves to such an address appears as `DlpWebhookTransportError`.

The first four error types count toward the breaker. `DlpWebhookBlockedError` (an unparseable URL, or one that isn't `https://` on port 443) and `DlpWebhookRelayError` (a failure within Anthropic's systems) don't. During shadow mode, when denials block nothing, no error counts, so an untripped breaker there doesn't show that replies are correct.

**Split the denial wording.** The server's `deny_reason` explains the specific request or file. Contact details fit in **Custom blocked prompt message**, at most 500 characters, shown after the reason and a blank line. Left unset, it falls back to a default that sends users to their administrators, and it can be turned off entirely.